**Q: I'm prepping a target profile and expected the S&P Global tear-sheet skill to interview me about who the acquirer is and who else might bid. Isn't it supposed to ask?**

It isn't. The tear-sheet skill in the S&P Global plugin (anthropics/financial-services) tells Claude to listen for that context but not to prompt for it. You might mention the acquirer ("we're looking at this for our platform"), what you sell ("we sell data analytics to banks") or likely buyers ("this would be interesting to Salesforce or Microsoft"). Claude is then to incorporate those details into the relevant synthesis sections, namely Strategic Fit, Conversation Starters and Deal Angle. If you want such context reflected, volunteer it in your request.